Can a request to Claude Haiku 5.5 or Claude Opus 5 switch effort mid-conversation through a `system` message? Through Anthropic's Claude API it can, as can requests to eight more models: Claude Opus 5.5, Claude Opus 5.6, Claude Sonnet 5.5, Claude Sonnet 5.6, Claude Fable 5.1, Claude Fable 5.2, Claude Mythos 5.1 and Claude Mythos 5.2. These ten make up the Claude API's list for the Messages API beta called per-message effort, which requires the `mid-conversation-output-config-2026-07-01` beta header.